Setup token revocation on a Claude Enterprise MCP tunnel is the first of three steps, performed once per token. An Owner revokes the token if it isn't revoked yet, you print the certificate authority (CA) fingerprint of each install, and the Owner compares those with **Certificates** on the tunnel's page. The comparison matters because a CA that the token added survives revocation. Don't expect a forward proxy's CA among them. If the tunnel never had a setup token, skip all three steps.